The Claude Mythos 5 context window holds 1M tokens, and the model takes text and images as input while producing text as output. How much material that is depends on the tokenizer. On the current one, which arrived with Claude Opus 4.7, 1M tokens corresponds to roughly 555k words or 2.5M Unicode characters. Models released before Opus 4.7 fit more, about 750k words, into the same token count. Mythos 5 requires verification.